**Case profile: Thomson Reuters, CoCounsel and Citations**

CoCounsel is the AI platform of Thomson Reuters. It is powered by Claude and helps legal and tax professionals synthesize expert knowledge and deliver comprehensive advice to clients. Anthropic featured the company when it announced Citations, its API feature for tying Claude's answers to passages in source documents, on June 23, 2025.

Jake Heller, Head of Product for CoCounsel, explained why references matter to the product: "For CoCounsel to be trustworthy and immediately useful for practicing attorneys, it needs to cite its work." Thomson Reuters had tried to meet that requirement in-house. "We first built this ourselves, but it was really hard to build and maintain," Heller said, and he gave that as the reason the team was excited to test Anthropic's feature. In his assessment, Citations makes citing and linking to primary sources much easier to build, maintain and deploy to users, helps minimize hallucination risk, and strengthens trust in AI-generated content.

Separately from this customer account, Anthropic listed three example uses for Citations:

- **Document summarization:** concise summaries of long documents, like case files, in which every key point links back to its original source.
- **Complex Q&A:** detailed answers over a large corpus, like financial statements, with each response element traced to specific sections of the relevant texts.
- **Customer support:** systems that answer complex queries by consulting multiple product manuals, FAQs and support tickets, always citing the exact source of the information.